When `AI_FLOW_INPUT` has no value, Claude is told to review the merge request (MR) and implement the requested changes. Otherwise the variable's content becomes the task. The tools it may use are Bash, Read, Edit, Write and `mcp__gitlab`.

```bash
claude -p "Task: ${AI_FLOW_INPUT:-'Review this MR and implement the requested changes'}" --permission-mode acceptEdits --allowedTools "Bash Read Edit Write mcp__gitlab" --debug
```

This command comes from the quick-setup job of Claude Code for GitLab CI/CD, which is in beta. Setups that provide a GitLab MCP server can optionally launch it beforehand with `/bin/gitlab-mcp-server || true`.